**Do all the WIF list endpoints page the same way? I'm hunting for a cursor on a rule's workspace list.**

That particular list has none. `GET /v1/organizations/federation_rules/{rule_id}/workspaces` returns the full set in one response, without pagination.

The three main Workload Identity Federation (WIF) lists in the Claude Admin API (service accounts, federation issuers and federation rules) do paginate. They accept `limit`, the page size, from 1 to 100 with a default of 20. A rules response looks like this:

```json
{
  "data": [{ "id": "fdrl_...", "name": "gha-deploy", "...": "..." }],
  "next_page": "..."
}
```

Take the `next_page` value and send it as the `page` query parameter on your following request.